**`undici` 7 as the Node.js proxy for the Anthropic TypeScript SDK**

`undici` is the npm package whose `ProxyAgent` sends the Anthropic TypeScript SDK's requests through a proxy on Node.js. Install major version 7, build an agent from the proxy URL, and hand the agent to `fetchOptions` as `dispatcher`.

```bash
npm install undici@7
```

```typescript
import * as undici from "undici";

const proxyAgent = new undici.ProxyAgent("http://localhost:8888");
const client = new Anthropic({
  fetchOptions: { dispatcher: proxyAgent }
});
```

Version 8 is the one to avoid on Node.js 22 and 24. Its `ProxyAgent` doesn't work there with the built-in `fetch` that the SDK relies on.